Making the Claude Code chat fill the whole panel in VS Code's new look became possible on December 16, 2026, and plans in the plan tab could grow wider as well. One setting governed both in version 2.1.349. Choosing the value `full` expanded the chat, and in the new look the plan tab took its width from the same place: `claudeCode.transcriptWidth`.